The subscription invoice for a Claude Team plan purchased directly on the web is issued at the start of each billing cycle, either every month or once a year depending on the billing interval. It charges the full seat price for each seat on the plan at that time. On a monthly plan, the renewal charge is the monthly seat price times the number of seats. On an annual plan, it is the monthly seat price times 12, times the number of seats.